**Q: I take it deposition-prep is meant to look past FRCP 30 and check local rules and the judge's own orders too. Correct?**

Correct. The deposition-prep skill in Anthropic's claude-for-legal litigation-legal plugin tells Claude to research the deposition rules that apply to the forum and the witness type. The authorities it lists are FRCP 30 or the state equivalent, local rules, and the judge's standing orders on depositions. Claude is to cite primary sources for these rules.

The instruction comes with a warning against a one-size prep structure. The skill says that question form, the approach to documents and the use of impeachment material all depend on the witness's posture, such as adverse, friendly, neutral or corporate representative.